**Q: So I hooked my MCP server up to Claude Code, and most tools work, but one simply isn't there. I suspect its input schema. How do I confirm that, and how do I get the tool back?**

The quickest check is to ask Claude why the tool is missing. When Claude Code excludes an MCP tool because its input schema is invalid, it informs Claude which tools were left out and for what reason. The same reason is recorded in that server's log.

The repair happens on the server: correct the schema, which means valid top-level property names and, where it applies, conformance to JSON Schema draft 2020-12. The tool reappears the next time Claude Code loads that server's tools.